A data analyst left an insurance brokerage last month. Grace, Primary Owner of the brokerage's Claude Enterprise plan, sees several of his artifacts in the company-wide download and clicks the links, expecting to pick up where he stopped. Some of them won't open.

This is expected. The artifact list in a Claude organization data export includes users' private artifacts, but the links don't give the Primary Owner access to them. Grace may not be able to open private artifacts that belong to current or former users, so the same can happen with a colleague who still works at the brokerage. An entry in the list tells her that the artifact exists, while opening it still takes an active Claude account with access to that artifact.